**I sent a coworker my file ID in chat and she can't get to the file. Bug?**

*We both have the `user` role on our company's self-hosted Claude Managed Agents server. I uploaded a spreadsheet export and thought the ID was all she needed!*

That's expected behavior. The Files API, in preview on self-hosted Claude Managed Agents, decides access by role, and knowing an ID doesn't grant it. Someone with the `user` or `developer` role reaches two sets of files: their own uploads, and the files of sessions that they can read. Your upload isn't hers, so she can reach it only if it's among the files of a session that she can read.

Administrators and the server API key reach every file. Even with access, clients can't download an upload.